A security-training startup runs a tutoring chat on `claude-fable-5-2` with a backup model, `claude-opus-4-8`, configured for declined requests. Its logs still show the occasional response marked as refused, and the developer wonders whether the backup was ever tried.

The backup comes from server-side refusal fallbacks, a beta feature of the Claude API: when the requested model declines on policy grounds, the API re-runs the same request on the fallback model inside the same call. With `fallbacks` set, `stop_reason: "refusal"` on the final response means the whole chain refused. Both the requested model and the fallback declined. The Python SDK code can read `stop_details` to learn why:

```python
response = client.beta.messages.create(
    model="claude-fable-5-2",
    max_tokens=16000,
    betas=["server-side-fallback-2026-07-01"],
    fallbacks=[{"model": "claude-opus-4-8"}],
    messages=[{"role": "user", "content": "..."}],
)

if response.stop_reason == "refusal" and response.stop_details:
    print(f"Category: {response.stop_details.category}")
    print(f"Explanation: {response.stop_details.explanation}")
```